**Searching Confluence spaces and people as well as content**

Looking for a person in Confluence Cloud takes a Confluence Query Language (CQL) expression such as `user.fullname ~ "jane"`, sent to `GET /rest/api/search/user`. When one query should span content, spaces and users together, the endpoint is `GET /rest/api/search`, and each hit appears under `.results[].content`, `.results[].space` or `.results[].user` according to its type. As the confluence plugin's API reference in Anthropic's claude-tag-plugins repository records, that combined search accepts `cql`, `limit`, `start`, `includeArchivedSpaces` and `excerpt` (`highlight`, `indexed` or `none`).